Yuki is writing a script that reads Terraform state and lists her organization's Anthropic encryption key records. She plans to check that every identifier starts with the same prefix and wonders whether that assumption always holds.

It does not hold everywhere. In the Anthropic Terraform provider, the read-only `id` of an `anthropic_external_key` resource identifies the external key config, and it takes one of two forms. Normally it is a tagged ID prefixed `ekey_`. On Claude Platform on AWS, it is an AWS KMS key's ARN instead. A script that insists on `ekey_` would reject valid identifiers from Claude Platform on AWS.

The resource has three other read-only attributes that Yuki can include in her report: `attachment`, which shows whether any workspace uses the config to encrypt its data, and the strings `created_at` and `updated_at`.